**Before first launch: somewhere for the worker to put memory stores**

A self-hosted worker in Claude Managed Agents (beta on the Claude API) needs a place it can write to before it downloads any memory store, and that place has to be ready when the worker starts. Mac users follow a separate procedure, since the read-only root volume blocks creation of `/mnt`. On other POSIX hosts, one line makes the directory and sets its owner, which should be the worker's user:

```bash
sudo mkdir -p /mnt/memory && sudo chown "$USER" /mnt/memory
```